Marisol maintains the help pages for a regional credit union's website, and her manager has asked her to add Zoom Cobrowse to them. Before opening an editor she wants to know how the software gets into the site at all. Her pages are not assembled with a package manager, and she worries that this rules the project out.

The Cobrowse SDK skill in the Zoom plugin, a partner-built Claude plugin in Anthropic's knowledge-work-plugins repository, addresses this under the heading "Distribution Methods". It states that Zoom Cobrowse supports two kinds of integration: CDN-based, meaning delivery from a content delivery network, and npm-based, meaning installation through the npm package manager. The skill makes the choice depend on the application's architecture. Marisol therefore has a second supported method besides npm, and her next step is to look at how her site is built and match it to one of the two.